A security analyst holding an IP address and a time from a SIEM (security information and event management) alert can look for the matching Claude event. In the Compliance API, those two values correspond to `actor.ip_address` and `created_at` on an `Activity` record from the Activity Feed. Three more fields work for the same correlation: `actor.user_id` and `actor.email_address` identify the person, and `actor.user_agent` holds the user agent.